**Which store actions are final?**

Of the six actions available on a Claude Managed Agents memory store (beta) itself, two deserve a confirmation step in any admin tool. One turns the store read-only with no path back, and it is called `archive`. The other erases the store for good, including every memory and every version it contains, and it is called `delete`. The remaining four bring a store into existence, fetch it, modify it and enumerate the workspace's stores: `create`, `retrieve`, `update` and `list`.